# How to Run the Claude Customer Support Agent Locally

These steps start the Claude Customer Support Agent, a quickstart in Anthropic's anthropics/claude-quickstarts repository, on a development machine.

**1. Check Node.js.** The project needs Node.js 20 or a later version. It is built on `@anthropic-ai/sdk` v1.x, the Anthropic TypeScript SDK.

**2. Clone the repository and install dependencies.**

```
npm install
```

**3. Get a Claude API key.** Go to console.anthropic.com, then sign up or log in. Click "Get API keys" and copy the key.

**4. Create the environment file.** Add a file named `.env.local` in the root directory and give it three variables:

```
ANTHROPIC_API_KEY=your_anthropic_api_key
BAWS_ACCESS_KEY_ID=your_aws_access_key
BAWS_SECRET_ACCESS_KEY=your_aws_secret_key
```

The Claude API key from step 3 replaces the placeholder on the first line. The other two lines take an AWS access key and an AWS secret key, which are obtained through IAM (Identity and Access Management) in the AWS Management Console. The leading "B" in those two names is intentional and should be typed as shown. The README says it adds the letter in front of the AWS variables for a reason connected with deployment.

**5. Start the development server.**

```
npm run dev
```

**6. Open the app.** Point a browser at http://localhost:3000.